**`has_more` and `next_offset` in paginated tool output**

`has_more` is a boolean in the output of the sample search tool from the Node/TypeScript guide of Anthropic's mcp-builder skill (MCP TypeScript SDK v1). It is computed as `total > params.offset + users.length`. The output also contains `total`, `count`, `offset` and the list of items, here `users`. A further field, `next_offset`, equals `params.offset + users.length` and is included only when more results remain.

```typescript
const output = {
  total,
  count: users.length,
  offset: params.offset,
  users: users.map((user: any) => ({
    id: user.id,
    name: user.name,
    email: user.email,
    ...(user.team ? { team: user.team } : {}),
    active: user.active ?? true
  })),
  has_more: total > params.offset + users.length,
  ...(total > params.offset + users.length ? {
    next_offset: params.offset + users.length
  } : {})
};
```